A trace that runs from your application's work down to the Claude API has a fixed hierarchy: the API span sits within the Anthropic SDK's span, and that SDK span sits within yours. What produces this OpenTelemetry structure is the placement of the call. Invoke the Anthropic SDK while one of your own spans is active, which in Python can be the body of a `with tracer.start_as_current_span(...)` block.